More people going from an idea to a business or product much faster was the future one executive forecast in an Anthropic customer story. He expected AI to cut time to execution for many things and to give more equal access to knowledge and experience, and he likened using AI to having designers, engineers, PMs and CFOs available. The prediction came from Bryan McCann, CTO of You.com, a company that uses Claude on its platform.